The Spara plugin in the Claude Marketplace lists 21 tools. Four have names that concern agents: `create_agent_folder`, `get_agent_config`, `list_agents` and `propose_instruction_edit`. Another four are named for channels: `create_channel`, `get_channel`, `list_channels` and `update_channel`. Spara describes itself as a platform for agent-led growth whose AI agents talk directly to buyers, and these eight tools are part of what its plugin provides.